**Q: "Top seller" just means highest revenue in the content-strategy skill, correct?**

Not correct. The content-strategy skill in Anthropic's Small Business plugin lists that assumption as its bad example. It notes that "what's selling" can be measured by revenue, margin, velocity (how fast a product sells), customer lifetime value or retention, and that different metrics tell different stories. Picking the wrong one prioritizes products that look good once but don't deliver repeat customers.

Claude is told to ask the owner instead: "How do you measure success? Revenue? Profit? Customer lifetime value? Repeat purchases?" It then ranks products by the metric the owner chose, or combines multiple metrics for balance.